`ant auth login` is the login command of the `ant` CLI, the command-line tool for the Claude API. The credentials it produces are not limited to `ant` commands. A developer can use the same credentials to call the Claude API with `curl` or with another HTTP client, by sending the login's access token as a bearer token in the `Authorization` header.